Priya runs support tooling for an online furniture shop. She has a Claude agent session running and needs to pass it a customer's question about an order, but she is unsure where that text goes.

The Send Events endpoint of Managed Agents, a beta part of the Claude API, handles this. The call is `POST /v1/sessions/{session_id}/events`. The session's id is a string in the path, and the body holds an `events` array listing whatever should be delivered to that session. Priya's question becomes one `user.message` entry:

```bash
curl https://api.anthropic.com/v1/sessions/$SESSION_ID/events \
    -H 'Content-Type: application/json' \
    -H 'anthropic-version: 2026-10-21' \
    -H 'anthropic-beta: managed-agents-2026-04-01' \
    -H "Authorization: Bearer $ANTHROPIC_API_KEY" \
    -d '{
          "events": [
            {
              "content": [
                {
                  "text": "Where is my order #1234?",
                  "type": "text"
                }
              ],
              "type": "user.message"
            }
          ]
        }'
```

Even a single message is wrapped in the array, because `events` is the body parameter that the endpoint reads.